**Q: I'm guessing the Descript plugin for Claude only has editing and export tools, nothing for browsing my drive or checking on jobs. Correct?**

That guess is mistaken. Alongside its editing, import, and export tools, the Descript plugin's listing in the Claude marketplace shows these:

```
search_drive
list_projects
get_project
list_folders
get_drive_info
open_descript
wait_for_job
list_jobs
cancel_job
report_upload_status
send_feedback
```

Going by their names, tools like `search_drive`, `list_folders`, and `get_drive_info` concern the Descript drive, while `wait_for_job`, `list_jobs`, and `cancel_job` concern jobs.